Rosa supervises a team that investigates supplier invoices that don't match their orders, and she has been asked for hundreds of examples of correct decisions to test a new agent. Her team has written five. Anthropic's article "Don't let infrastructure slow down your agent build" (Alexander Bricken, December 14, 2026) says the answer often lies in discovering how the business already records its inputs and outputs. An exception arrives, a person investigates, and the chosen resolution is saved in the same system. Each closed case therefore holds an input and a human decision. A frozen copy of that data captures both, so ground truth exists before the agent does, and the test set grows from a few handwritten cases to a representative sample without a redesign. Without such a copy, the operations team has to recreate the ground truth by hand.